`POST https://api.anthropic.com/v1/agents` creates an agent in Claude Managed Agents (beta `managed-agents-2026-04-01`) and responds with the agent's `id`, such as `agent_abc123`. A minimal example sends a `name`, a `model` and a `tools` array. Here the model is `claude-opus-5-6`, and the single `tools` entry is the `agent_toolset_20260401` toolset with the `auto` permission policy and both web tools disabled.

```bash
curl -X POST https://api.anthropic.com/v1/agents \
  -H "Content-Type: application/json" \
  -H "x-api-key: $ANTHROPIC_API_KEY" \
  -H "anthropic-version: 2026-10-21" \
  -H "anthropic-beta: managed-agents-2026-04-01" \
  -d '{
    "name": "Coding Assistant",
    "model": "claude-opus-5-6",
    "tools": [
      {
        "type": "agent_toolset_20260401",
        "default_config": { "permission_policy": { "type": "auto" } },
        "configs": [
          { "name": "web_fetch", "enabled": false },
          { "name": "web_search", "enabled": false }
        ]
      }
    ]
  }'
# -> { "id": "agent_abc123", ... }
```